When corporate counsel need findings from a virtual data room (VDR) folder sorted according to their own materiality thresholds, the command in Anthropic's corporate-legal plugin is `/corporate-legal:diligence-issue-extraction`. Turning those diligence findings into a disclosure schedule that follows the purchase agreement's format is the job of `/corporate-legal:material-contract-schedule`. For a board or committee consent drafted in house format after a precedent search of the consents repository, the command is `/corporate-legal:written-consent`.